**Fallback with fast mode: platform availability**

Fallback with fast mode covers the speed at which another Claude model handles a refused request. It is stable on these platforms:

- Claude API
- Amazon Bedrock
- Amazon Bedrock (bedrock-runtime)
- Claude Platform on AWS
- Claude Models on Google Cloud (Anthropic managed)
- Claude Models on Google Cloud (Google managed)
- Microsoft Foundry

Google managed Claude and Microsoft Foundry each have extra rules for client-side fallback and for your own retries.